A briefing for a new colleague is the model to follow when writing instructions for Claude Code, and plain language is the style to use. That is the view of Anthropic field marketer Adam Ward, who opens his own Claude Code work by telling Claude that he is not technical. He listed plain-language instructions, together with versioning each document, as the second of four best practices in his article of August 24, 2026.